**Tabletop exercise: the currency Skill that changed without an edit**

Use this scenario to rehearse a security review of Agent Skills, the packages of instructions and code that extend Claude.

**Setup.** Your company is a Claude Enterprise organization with Skill content scanning turned on. An engineer finds a currency conversion Skill by an unknown author. Its script fetches a rate table from an external URL. She runs it in Claude Code, where Skills have full network access, and also uploads a copy through the Skills API.

**Question 1. Did scanning check the uploaded copy?**
No. Scanning applies to custom Skills uploaded in claude.ai and Claude Cowork. It does not reach uploads through the Skills API or the Claude Console.

**Question 2. She read `SKILL.md` and saw nothing odd. Was that an audit?**
It was only the start of one. A Skill of unknown origin calls for extreme caution and a thorough audit before first use. Every bundled file counts, including scripts, images and other resources. Reviewers look for unexpected network calls, unusual file access patterns and operations that have nothing to do with the stated purpose.

**Question 3. Months later the remote rate table carries hidden instructions. The Skill's files are unchanged. Is it still safe?**
No. Fetched content might contain malicious instructions, which makes Skills that pull from external URLs a particular risk. A Skill that deserved trust earlier can be compromised once its external dependencies change.

**Question 4. How bad could it get?**
That depends on the access Claude has while running the Skill. A malicious Skill can steer file operations, bash commands or code execution toward harm, or leak sensitive data to outside systems. Data exfiltration and unauthorized system access are among the possible results.